Seven evidence defects turned up in twenty otherwise-confirmed rows during Run 1, according to the gap inventory prompt of Anthropic's Claude Code Migration Kit, which cites RUN-NOTES for the figure. The prompt sets that result beside a cost: assigning a pair of reviewers to every batch doubles spending. The defects were caught by the skeptic round, in which two reviewers independently attack the gap inventory's proposed translation entries.